**Q: I've got a CLAUDE.md inside one of my subfolders, and Claude had its instructions loaded all morning. After the session compacted, they seemed to be gone. What happened?**

Claude Code treats nested instructions differently from project-root ones. A subdirectory's CLAUDE.md, a subdirectory's `.claude/rules/` files, and rules with `paths:` frontmatter all load on demand into the conversation history. Compaction summarizes that history, so these instructions can be summarized away along with everything else.

They are not lost from your project. Claude Code reloads them on demand afterward; path-scoped rules, for instance, load alongside the files they match. The project-root CLAUDE.md and unscoped rules work differently, since Claude Code reloads those from disk after compaction.